Going from uncommitted edits to an open pull request takes several actions: branching off main when still on it, staging and committing, pushing to origin and running the GitHub CLI's `gh pr create`. In Claude Code, one slash command performs that whole sequence and hands back the URL of the new pull request for review. It belongs to Anthropic's Commit Commands Plugin and is called `/commit-push-pr`; a new branch is made only when the user is currently on main.